**My domains are well formed and under the limits, but creating the Managed Agents agent still fails. What else gets rejected?**

Three web tool values depend on the search and fetch providers, and the Claude Managed Agents API refuses them even when the formatting is fine:

1. An `allowed_domains` entry for a site that Anthropic's crawler is not allowed to access.
2. A `user_location.country` the search provider doesn't support. That message ends in `user_location.country: not a country the search provider supports`.
3. A `user_location.timezone` that isn't a valid IANA time zone name. `America/Los_Angeles` is an example of a valid one.

`user_location` is the `web_search` setting that localizes results. These checks run on agent create and update, and on session create or update requests that supply `tools`.